A startup's only infrastructure engineer, Camila, keeps all monitoring in Google Cloud and would like usage data from the Claude apps gateway to arrive there with nothing in between.

The gateway can authenticate its telemetry exports with Google Cloud credentials, provided the gateway server runs Claude Code v2.1.284 or later. She first makes Application Default Credentials available on that server and grants the account behind them the roles Google's Telemetry API needs, for example `roles/telemetry.writer`. Then she adds a destination in `gateway.yaml` that points at Google's OTLP host and sets `auth` to `{ google: {} }`:

```yaml
telemetry:
  forward_to:
    - url: https://telemetry.googleapis.com
      auth: { google: {} }
```

One step remains. Because Google wants a location and an instance for metrics, she also sets `cloud.region`, `service.instance.id`, and `gcp.project_id` under `telemetry.resource_attributes`.